A discovery attorney notices that plainly legal advice from a company's Brussels lawyer was sent to her queue instead of being passed as clearly protected. She suspects an error.

It is intended. The privilege-log-review skill in Anthropic's claude-for-legal repository (litigation-legal plugin) tells Claude never to classify an in-house counsel communication as "confidently privileged" without stating which privilege regime applies. The ✅ "confidently privileged, no flag" tier is designed to bypass attorney review, and the skill says that is exactly where the *Akzo Nobel* risk lives: under that case, in-house communications are compellable in EU competition proceedings.

When the jurisdiction is non-US or the matter touches EU regulators, there is no ✅ tier for in-house communications. Everything goes to 🟡 "flag for attorney review with jurisdiction note," with review by a litigation specialist in that jurisdiction before privilege is asserted.